Midway through the month, a master's student applies for free Claude API credits for an AI safety thesis. His draft results are due to his advisor in ten days, and he keeps refreshing his inbox in hopes of a quick decision.

Anthropic's External Researcher Access Program runs on a monthly cycle: submissions are evaluated on the first Monday of each month. Anthropic uses that schedule to manage the program sustainably and give applicants fair consideration. An application sent mid-month therefore waits for the next first Monday, which falls after his deadline.

He doesn't have to stall. Applicants whose timeline can't absorb the wait are welcome to purchase API credits in the interim and start work immediately. A Claude Console account provides API access without contacting Anthropic first. If the application is approved, he will be notified promptly after the monthly evaluation.